# Troubleshooting: An MCP Agent Got Slower and Worse After Adding Servers

**Symptoms.** Your Model Context Protocol (MCP) host application worked well with a few tools. After you connected many more servers, token usage climbed, responses took longer, and the model's performance declined.

**Likely cause.** The host probably sends every connected server's tool definitions to the model at the start of each conversation. That naive design is fine for a handful of tools, but once dozens of servers expose hundreds of tools, definitions can take up the majority of the context window before the user's message is even read. If the agent also passes large intermediate results through the model between sequential tool calls, the problem compounds.

**Diagnosis.** Compare the space that tool definitions occupy with the available context window. A small tool set that uses only a small part of the window needs no change, and loading everything remains fine. When definitions claim a significant part of it, the client should move to progressive discovery, the pattern that controls when definitions enter context.

**Fix.**

1. Keep fetching definitions with `tools/list` as normal.
2. Stop injecting them into the model's context at the start.
3. Give the model a lightweight `search_tools` meta-tool so that it can look for tools.
4. Add a full definition to the context only when it is needed.

**Prevention.** MCP's client best practices recommend a threshold expressed as a percentage of the context window, with 1%-5% as an example range. The client loads tool definitions and switches to progressive discovery as soon as the threshold is reached.